**Q: I'm new to this. When Claude is connected to YouTrack, does it have any way to look up our projects and the people on them?**

Yes. The YouTrack plugin for Claude offers six lookup tools, two each for projects, users and groups. Projects are covered by `find_projects` and `get_project`. For individual users, the plugin provides `find_user` and `get_current_user`. User groups have their own pair: `find_user_groups` for finding groups and `get_user_group_members` for getting a group's members. These six sit alongside the plugin's tools for issues, time logging and knowledge base articles.